**`transaction_decisions` and `audit_events` collections**

`transaction_decisions` and `audit_events` are the MongoDB Atlas collections that receive new documents when the Claude Cookbook fraud review agent on Claude Managed Agents records a decision. The first gets the decision document and the second gets one audit event. A non-escalated case logs `decision_stored`. An escalated case logs `escalated_to_human` with severity `warning`, built in Python by the cookbook's `build_audit_event` helper:

```python
audit = build_audit_event(
    "escalated_to_human",
    transaction_id,
    decision_id=decision_doc["decision_id"],
    severity="warning",
    event_data={"human_decision": decision, "recommended_decision": recommended_decision},
)
```